**The `owner/repo` shorthand and managed allowlists in Claude Code**

The `owner/repo` shorthand for adding a plugin marketplace points at github.com. When the `strictKnownMarketplaces` allowlist in your organization's managed settings permits a different git host by hostname, the shorthand is refused with `Marketplace source '<source>' is blocked by enterprise policy` and a `Tip:` saying the shorthand assumes github.com. If the repository lives on your internal host, add it again with its full URL:

```text
git@git.example.com:owner/repo.git
```